Mei copied the failure handling from the Claude Cookbook scheduled repository reviewer into a project whose virtual environment she set up a while ago. Before putting it on a schedule, she wants to know whether her installed packages are new enough.

The version to check is that of `claude-agent-sdk`, the Python package for the Claude Agent SDK. Release 0.2.140 added the typed `ResultError`, and the recipe catches that error on its failure path, so it requires 0.2.140 or later. An upgrade takes one command:

```
pip install -U "claude-agent-sdk>=0.2.140" python-dotenv
```

Two more prerequisites apply. The interpreter must be Python 3.11 or later, and Mei needs an Anthropic API key. With those three in place, the recipe's `except ResultError` path has the typed error it depends on.